**My usual pagination loop stops when a page comes back shorter than the limit. Is that safe for the Compliance API's user preferences list?**

No, that loop can end early and miss members. On `GET /v1/compliance/organizations/{org_uuid}/user_preferences`, the beta endpoint that returns Claude Enterprise members' saved instructions for Claude, a page can hold fewer results than `limit` and still have more pages after it. Even an empty `data` array may not be the last page.

Use the pagination fields as the stop condition. Keep requesting, with `next_page` passed back unchanged as the `page` parameter, until `next_page` is `null`. That is the same point at which `has_more` is `false`.